For a podcast studio's guest-scheduling assistant, a developer hand-writes confirmation templates such as "Event evt_123 created", and hosts find them robotic. The Claude API already supplies a readable sentence at the end of a tool exchange.

In a single-turn exchange with one tool call, once `claude-opus-5-6` receives the `tool_result` block reporting the tool's outcome, it writes a final natural-language answer, and `stop_reason` changes from `"tool_use"` to `"end_turn"`. With `followup` as the reply to the `client.messages.create` request that carried the result, in the Anthropic Python SDK:

```python
print(followup.stop_reason)
final_text = next(block for block in followup.content if block.type == "text")
print(final_text.text)
```

The code finds the text block by type and prints it. A sample confirmation reads, "I've scheduled your 30-minute sync with Alice and Bob for Monday, March 30 at 10am."